A platform engineer switches the computer-use-best-practices demo from anthropics/claude-quickstarts over to Google Cloud, and the program exits with an error before doing anything. The message names a setting she never touched.

The demo's README describes the advisor tool and server-side autocompaction as first-party-only beta features. Enabling either one with `provider != "anthropic"` raises a `ValueError` at startup, and the error names the conflicting setting. `enable_advisor_tool` defaults to `false`, but `enable_autocompaction`, which lets the server summarize older context, defaults to `true`.

She has two ways to proceed: set the named field to `False`, or switch the provider back to `"anthropic"`. Using the `CU_<FIELD_NAME>` overrides, the first option looks like this:

```bash
CU_PROVIDER=vertex CU_ENABLE_AUTOCOMPACTION=false \
  python -m computer_use "open TextEdit and type hello world"
```